**Why `best` stopped giving Fable**

Samir, a freelance developer, uses Claude Code for long database migrations and has always typed `/model best` before starting one. He used to land on a Fable model. After an update, `/status` shows Opus.

The alias changed meaning. In Claude Code v2.1.321, `best` changed to resolve to the same model as the `opus` alias. Earlier versions used the model that `fable` resolves to, where Fable was available, which explains what Samir remembers.

To get Fable again he should ask for it by its own alias:

```text
/model fable
```

The `fable` alias selects the Fable model for his provider and is meant for the hardest and longest-running tasks. On v2.1.321 or later, `best` and `opus` are interchangeable, so any script of his that passes `best` to `--model` needs the same edit.